Marcus, an IT administrator, was asked to give Claude Tag access to his company's paging tool. He started looking for a server to host and asked an engineer whether her personal claude.ai setup could be shared with the team.

Neither step applies. The PagerDuty connector in Claude Tag calls PagerDuty's HTTP API. It is not an MCP server, and it is not a member's personal claude.ai connector. Marcus therefore sets it up as an organization admin rather than borrowing anything from a colleague's account.

In practice he generates an API key in PagerDuty, adds the connector under **Organization settings > Claude Tag > Claude's connectors**, and pairs it with the PagerDuty plugin from Anthropic's plugin marketplace so that Claude knows how to call that HTTP API.